The permanent hosting for an aquarium's prompt-checking service won't be approved until next month. Its developer proposes a stopgap: expose the staging machine through a tunnel service, run a few trials against Claude, and move to the real address later.

That stopgap can't work with Inference hooks, the Claude Enterprise feature that asks an AI security server for an allow or deny verdict on prompts and tool calls. Anthropic's network policy blocks reverse-tunnel hosts, meaning ngrok and services like it, so they are unsupported as endpoints. Trial runs get no exemption.

The developer should instead put the staging copy on a domain the aquarium controls. The same endpoint rules apply there as for the final server: an `https://` URL on port 443, a publicly routable host, and no redirects along the way.